An `ArgumentException` raised while configuring credentials after an upgrade to the Anthropic C# SDK v13 can come from assigning two of them. The initializer `new() { ApiKey = apiKey, AuthToken = token }` triggers it, and dropping one property fixes it:

```csharp
AnthropicClient client = new() { AuthToken = token };
```

The same error appears when replacing a credential on self-built `ClientOptions` while the earlier one is still present; clear that one to `null` beforehand, since `null` is ignored. The rule covers any pair among `ApiKey`, `AuthToken` and `ClientOptions.Credentials`.